Keeping large language models (LLMs) from losing track of project work is the stated purpose of one Jira-like tracker in the Claude marketplace. The tracker runs as an MCP server for AI agents, and its listing names four traits: SQLite storage, per-project scope, a full hierarchy and activity logging. The plugin described this way is Saga — Project Tracker for AI Agents.